**Q: I'm writing my first Claude Code plugin command that looks things up through an MCP server. Is there a recommended shape for "find some records and show them to the user"?**

Yes. The mcp-integration guide in the plugin-dev toolkit (`tool-usage.md` in anthropics/claude-plugins-official) calls it the "Search and Process" pattern. MCP is the Model Context Protocol, and a configured MCP server supplies the tools the command calls. The pattern has four steps: Search calls the search tool with filters, Filter narrows the results locally if needed, Transform processes each result, and Present formats and displays them to the user. The tool name below is the guide's example, from a plugin named `api` with a server named `server`.

```markdown
Steps:
1. **Search**: mcp__plugin_api_server__search with filters
2. **Filter**: Apply additional local filtering if needed
3. **Transform**: Process each result
4. **Present**: Format and display to user
```